**Worked example: fixing a bug with Claude Tag in an engineering channel**

An engineering team uses Claude Tag, which lets people give Claude tasks by tagging it in a thread. Their admin has connected the codebase to the channel, and that connection is what allows Claude to read the code and act on it.

Priya reports in a thread that the export button produces an empty file. She writes, "@Claude find the cause of the empty export and fix it."

A bug fix takes longer than the few seconds that most questions need. Claude lets Priya know right away that it is on the task, in this case with a quick reaction to her message.

Because this is a bigger task, Claude shows its plan first. Priya reads it and replies that the fix should stay inside the export module. The plan gives her a chance to adjust the approach up front, and she can still redirect Claude once the work is under way.

Claude works in the background and shows its progress while Priya turns to other things. It reads the code, writes the fix and opens a pull request under its own account. Each step is reported back into the thread where the bug came up.

After reviewing the pull request, Priya adds, "In future, put the cause of the bug at the top of the description." Claude remembers an instruction to do something differently and carries it to the next time. Corrections like this one are why Claude fits a channel better the longer a team works with it.